`Result: seconds, quality, cost` is the fourth column of the options table in a measured latency search, which compares many changes to a Claude API workload on an eval. An entry begins with a ratio to the baseline, the current setup, taken from the same pass in which the lever was measured. The ratio comes with its interval. Quality follows, and cost per task comes last. A pass runs a set of configurations over the same tasks, interleaved, with the baseline always among them.